Staff at a translation agency label things in Japanese, and the agency's admin tool applies one length rule to every name box: count the characters. Some long login names pass the tool and then fail with `400` and no error code.

The tool adds credentials to a Bundle with the Claude Tag API, a beta open to Claude Enterprise organizations only. The three name fields of a credential use different units. `display_name`, the credential's one-line label, allows 255 characters. A header's `name` on a `bearer` credential allows 128 bytes. `username` on a `basic` credential takes 1–512 bytes, so it can't be empty.

Since a Japanese character can occupy several bytes, the developer keeps the character count for `display_name` and switches the other two boxes to a byte count. `display_name` also can't be blank or contain `sk-ant-`.